Legacy ZDR, short for Legacy zero data retention, is incompatible with turning on Enterprise Frontier Safeguards (EFS) in an existing linked workspace. A linked workspace is a Claude Platform workspace tied to one customer's user profile. If it is on Legacy ZDR, the platform can't turn on EFS there. The way forward has two parts: create a new linked workspace for that customer, then move the customer's traffic to it.